**Dates and paging for name lookups**

`starting_date=2026-11-01` with `ending_date=2026-12-01` covers November 2026 on Get Chat Project Usage and Get Project Usage, since `ending_date` is exclusive. These Claude Enterprise Analytics API endpoints provide names for the project IDs in a Usage and Cost Analytics API report by project (beta, Claude Enterprise with access to project tags). Both are paged: resend the request with `page` set to `next_page` until `next_page` is `null`. The SDK and the `ant` CLI can handle that paging.